"How do I unfreeze the job?" asks a developer at an auction house. He submitted provenance essays for several hundred lots in one bulk run on Claude Opus 5.6, heard that long work can stop partway, and started building a button to restart the whole run.

No such button is needed. With Resumable Messages, a Claude API beta enabled by the `resumption-2026-10-08` header, a pause in the Message Batches API belongs to a single request. That request can stop before Claude finishes its turn, while the batch itself never pauses.

He should let the first batch end and then inspect each `succeeded` result. A message whose `stop_details` contains `resumption` with `type` `available` is a paused essay, and its `token` lets the turn continue. Those essays go into a later batch with their tokens and earlier output, and the completed ones need nothing more.